What remains by default after someone speaks a prompt to Claude on iOS or Android is the written version, stored as text in their chat history. The voice recording does not stay, because Anthropic's default for dictation is to delete the audio once the speech has been converted to text. An exception applies when a Free, Pro, Max, or Ultra user opts to share dictation recordings.